Your company may already run an OIDC identity provider that issues tokens to its workloads. Allowing those tokens to assert workload identity for your Claude Console organization means registering the provider with the Admin API, authenticated by an `org:admin` access token, the sole credential that these endpoints take. The registered provider is called a federation issuer in Workload Identity Federation, and you can spot one by its `fdis_...` ID.